Rafael's reporting script reads plugin releases across his company's linked Claude Enterprise organizations, and its log showed a mix of 400 and 404 errors. He had been treating them as one failure and retrying everything.

The two codes point to different mistakes on the Get Plugin Version endpoint of the Claude API's Plugins API. Its `organization_id` query parameter, which picks the child organization to read, must be a UUID or an `org_`-prefixed ID. Anything else, such as a subsidiary's name typed into the config, returns a 400. A well-formed value returns a 404 when the organization is not a child of the key's parent, or when the Plugins API is not available there. Rafael can fix the format for the 400s, and check the parent relationship and availability for the 404s.